**Briefing for reviewers: reading a vendor-check report**

*Subject:* output of the vendor-check skill in Anthropic's Legal Productivity Plugin, which summarizes existing agreements with a vendor.

*Status of the report.* The skill itself says it helps with legal workflows and gives no legal advice. Qualified legal professionals should verify every agreement status report against the original documents.

*Layout.* The header gives the search date, the sources checked and the sources unavailable. The body has five parts: Relationship Overview, Agreement Summary, Gap Analysis, Upcoming Actions, and Notes with context from email and chat. In the Agreement Summary, each entry records where the executed copy is stored.

*Fields per agreement.* The skill asks Claude to report:

- the type, such as NDA (non-disclosure agreement), MSA (master services agreement), SOW (statement of work), DPA (data processing agreement), SLA (service level agreement) or License Agreement;
- the status: Active, Expired, In Negotiation or Pending Signature;
- the effective date and the expiration date;
- whether it auto-renews, with the renewal term and notice period;
- key terms, meaning liability cap, governing law and termination provisions;
- amendments or addenda on file.

*Completeness.* Systems not connected via MCP (Model Context Protocol) cannot be searched, and Claude is told to say so. A missing contract lifecycle management (CLM) system leads to a suggestion to check it manually; missing email leads to a suggestion to search for "[vendor name] agreement" or "[vendor name] NDA". The report always distinguishes checked from unchecked sources. If nothing is found anywhere, Claude is to state that plainly and ask whether the agreements are kept elsewhere.